Code that checks for `"overloaded_error"` states its intent by name, where a check for 529 depends on remembering a number. The Claude API labels its errors with such strings, including `"rate_limit_error"`, `"authentication_error"` and `"invalid_request_error"`, and the SDKs let programs sort failures by them rather than by status code. Any exception derived from `APIStatusError` (the class family for non-2xx responses) hands back the string through its `.type` property, which Go and Java expose as the methods `.Type()` and `.errorType()`.